Chrome caps the amount of data that extensions normally store, yet Claude may need to keep more than that locally, such as complex instructions for a detailed workflow. Claude in Chrome, the browser extension available on Pro, Max, Ultra, Team, and Enterprise plans, goes beyond Chrome's normal limits by way of a permission you have to grant when installing it. The name of that permission is `unlimitedStorage`.